**Code review: authorization changes for self-hosted Claude Managed Agents 0.20.0**

Context: this deployment runs on Kubernetes and uses its own authorization service (a policy engine) instead of the built-in roles. The change under review edits the new release's `server.config`:

```diff
- auth.server/authorizer@v1
+ auth.server/authorizer@v2
```

It also proposes deleting the old action names from the policy rules after the upgrade.

**Comment 1, approved.** The version change is correct and belongs only in the new release's settings. Release 0.20.0 won't start with `@v1`, while the old release accepts nothing but `@v1`.

**Comment 2, blocking.** I see no rule updates ahead of the server upgrade. Release 0.20.0 renames some actions and divides others into narrower ones. A deny rule on an old name does nothing to the new name, so access can widen with no warning. Add the new names to rules and grants first. The table of names is in the documentation in the new archive; search it for `authorizer@v1`.

**Comment 3, blocking.** Please don't delete the old names yet. The old release still uses them, so they must stay for as long as a rollback is possible.

**Comment 4.** Go through every rule that matches actions by pattern. A rule allowing every `list` action, for instance, would let people read each other's memories in 0.20.0.

**Comment 5.** Does the service or the proxy in front of it inspect the `X-Cma-Extension-Interface` header? If so, make it accept both versions before the servers are upgraded.